**Adding one workspace tag and deleting another**

Leaving a tag out of an update does not delete it from a Claude Console workspace, because new tags are merged into the existing set. Deletion takes an explicit `None` value for that tag. One request can therefore add `env`, remove `cost-center`, and keep every other tag untouched. The Admin API method that behaves this way is `client.beta.organization.workspaces.update()` in the Anthropic Python SDK (1.1.0 or later, admin credential required), which also renames a workspace or changes its display color.

```python
client.beta.organization.workspaces.update(
    workspace.id,
    tags={"env": "sandbox", "cost-center": None},
)
```